The DeepIP connector, listed in the Claude marketplace, equips Claude for core patent research. With it, Claude can run keyword prior-art searches, search patents and assignees, and retrieve the details of a patent. The connector also looks up USPTO prosecution file histories, along with the prior art cited. DeepIP itself is an AI patent intelligence platform.